Pasting four thousand rows of ferry passenger counts into a prompt was the first attempt by a developer at an island ferry line. The numbers live in `data.csv`, and she would prefer that the agent open it as a file.

With Claude Managed Agents (beta), that takes two steps: upload through the Files API, then reference the returned ID as a session resource. In TypeScript:

```ts
const file = await client.beta.files.upload({
  file: fs.createReadStream("data.csv"),
});

const session = await client.beta.sessions.create({
  agent: agent.id,
  environment_id: envId,
  resources: [
    { type: "file", file_id: file.id, mount_path: "/data.csv" }
  ],
});
```

The `resources` array sits alongside `agent` and `environment_id`, which identifies the reusable container configuration. The file is mounted read-only at `/mnt/session/uploads/data.csv`, because `mount_path` is rooted under `/mnt/session/uploads/`. A bad `file_id` surfaces on the create call.